**How to project a Claude tier's low-effort cost before a model × effort search**

A model × effort cost search compares Claude model tiers at several effort levels on your own eval. The cost-plausibility screen decides beforehand which tiers belong in the grid, and it needs a projected cost for each candidate tier's low-effort cell.

1. Obtain a low-effort billing texture, meaning the token profile that your workload bills at low effort. The round-0 diagnostic, which precedes all grid spending, tests effort sensitivity with one or two inexpensive cells on the old model at a different effort, and that run supplies the texture. The diagnostic's other two signals, output-token share and turns per task, come from transcripts of the baseline repeats you ran to measure noise.
2. Multiply each candidate tier's token prices by that low-effort texture. Effort must match between the texture and the cell being projected.
3. If the only texture you hold was measured at the baseline's own effort, discount it by the effort ratio measured in round 0 before comparing it with the screen's bar, which is the medium-effort cell of the next tier down.
4. Write the verdict for each tier, and the basis for it, into the pre-registration, the search plan you fix before round 1.

Skipping the discount in step 3 biases the result in the dangerous direction. A profile taken at a different effort inflates a low cell's cost by approximately the effort ratio, and at screening time that inflation can drop a tier from the grid without any visible failure.